**Q: Is there a retention setting inside Claude Code that I need to find? We're a ZDR shop using it through the Anthropic API and want the covered models.**

Look at the workspace. When Claude Code runs through the Anthropic API, its data handling is governed by the workspace it operates in. If that workspace has retention enabled, Claude Code can use covered models (Mythos-class models and similar ones that Anthropic designates, which require 30-day retention of prompts and outputs).

For developers who sign in directly, enable retention on your organization's Claude Code workspace. This step is needed only by organizations with zero data retention (ZDR); others have nothing to configure.